After each release, a site reliability engineer named Hana has a script ask Claude to keep an eye on the deployment and react to anything that shows up. She notices that the script ends about five minutes after the watching begins and wants to know what ended it.

When Claude starts a Monitor watch in a `claude -p` run (Claude Code's non-interactive mode), the run stays open, and Claude keeps responding to what the watch reports. The wait ends at whichever comes first: the watch's own timeout, or the 10-minute cap on background work.

By default a watch times out five minutes after Claude starts it, which matches what Hana sees. The cap is the separate limit. It is counted from Claude's most recent turn and can be changed in milliseconds with `CLAUDE_CODE_PRINT_BG_WAIT_CEILING_MS`.